An online bookstore that uses a Claude-based recommendation assistant keeps its responses to review cases in its own Amazon S3 bucket. A developer has begun checksumming those files each night, in case Anthropic's review role edits or clears them.

The role has no means of doing so. Under Enterprise Frontier Safeguards (EFS), the review role in a customer-held bucket treats `review-responses/` as read-only. It holds `s3:GetObject` on `review-responses/*` and `s3:ListBucket` for that prefix, while none of its `s3:PutObject` or `s3:DeleteObjectVersion` grants include it. Writing, changing or deleting a response through this role is therefore not possible.

Access is narrower still for deletion sessions. Each Anthropic session carries a source identity that names its job, and the read and list statements both exclude `anthropic-efs-review-removal` with `StringNotEquals`. A session under that identity can neither fetch the bookstore's responses nor list them.